**Design note: logging, tracing and streaming in a TypeScript service on Claude Platform on AWS**

*Context.* Our service uses the AWS package from Anthropic's TypeScript SDK repository (`packages/aws-sdk` in `anthropic-sdk-typescript`). The package was prepared in 0.2.0 (2026-04-01), and the AWS client for Claude Platform on AWS that we call was added in 0.3.0 (2026-05-11). This note records three later changes that touch how we observe and consume requests.

*Streaming.* We stream responses that include tool calls. As of 0.5.0 (2026-06-18), the package's streaming code was changed to parse partial tool JSON input lazily.

*Logging.* Release 0.6.0 (2026-06-30) included a Bedrock feature that handed the client logger to the AWS credential provider chain. It was listed for Bedrock specifically, so we track it as relevant to Bedrock usage.

*Tracing.* Native OpenTelemetry tracing landed in 0.8.0 (2026-10-14). Its span creation depends on one condition: the app registers a global tracer provider. Ours does, so after the upgrade the SDK creates its spans with our provider, and they are exported alongside the traces we already collect. Requests also pick up trace context headers from the global propagator.

*Decision.* We leave tracing on in the main service, because we want SDK calls in the same traces as our own code. For a batch script where we don't want those spans, we opt out. Either passing `openTelemetry: false` to the client or setting an environment variable does it, and the script uses the latter:

```sh
export ANTHROPIC_OPEN_TELEMETRY=false
```